One test can serve for both quality and a secondary delay. If a user tuning a Claude API workload for speed has a limit on a second wait they watch, that limit is checked with the test used for the quality bar. It is recorded before the first comparison, next to the choice of which wait is measured and at which percentile. Together these make up rule 1 of the five decision rules in a measured latency search on an eval.